The Claude Cowork Product Guide compares two prompts to show the value of specifying output. According to Anthropic's guide, "Write a summary" is ten times weaker than "Write a one-page summary for our VP of Product that leads with the recommendation and keeps the background to a single paragraph." The longer prompt tells Claude Cowork the length, the reader, what comes first, and how much room the background gets.